An engineer at a developer-tools company generates starter codebases for customers. Her workaround is to request one module per call and then repair the inconsistencies between modules. She would prefer one very long answer to one prompt, and she can wait for it.

Long single-turn responses are the purpose of extended output, a beta available only on the Message Batches API, Claude's asynchronous route for Messages requests. Large code scaffolds like hers are one intended use. The others include book-length drafts, technical documentation, exhaustive data extraction and long reasoning chains.

To use it, she submits the prompt as a batch request with the `output-300k-2026-03-24` beta header, which allows `max_tokens` up to 300,000 instead of 128,000. She picks a model that has a batches ceiling in the output limits table, such as Claude Opus 5.5.